**The toolset refers to a server by name, not by address**

What value belongs in a toolset's `MCPServerName`? Not `https://mcp.example.com/mcp`, but the label given to that address, such as `my-server`. In a Go request for the Claude API's MCP connector (beta), address and label are declared together on `anthropic.BetaRequestMCPServerURLDefinitionParam`. Keeping the label in one Go variable ensures both places agree.

```go
serverName := "my-server"
servers := []anthropic.BetaRequestMCPServerURLDefinitionParam{
    {URL: "https://mcp.example.com/mcp", Name: serverName},
}
toolset := &anthropic.BetaMCPToolsetParam{MCPServerName: serverName}
```